An integration engineer is reproducing, by hand, the step that attaches dollar values and on-chain balances to a list of mismatches, and she is unsure how to type the list of IDs.

The tres-recon-gaps skill in the TRES Finance plugin for Claude Code does this enrichment by taking all IDs from the reconciliation results, after any asset filter, and passing them to the TRES Finance `assetBalance` query. It warns that `id_In` expects `[String]`, not `[ID]`, so the variable is declared that way (fields shortened here):

```graphql
query GetAssetBalancesWithFiat($ids: [String], $limit: Int, $currency: String) {
  assetBalance(id_In: $ids, limit: $limit, currency: $currency, excludeUnderDelegation: true) {
    totalCount
    results { id historicalBalance reconciliation }
  }
}
```

The currency is `"usd"` and the limit is 200:

```json
{"currency": "usd", "ids": ["<id1>", "<id2>", ...], "limit": 200}
```